# Troubleshooting: "limit reached" Appears Early in Claude Code

**Symptom.** You signed in to Claude Code with a Claude Enterprise seat, through Claude Desktop or `/login` in the terminal, and you see "limit reached, resets at *time*" sooner than you expected.

**Meaning.** An Enterprise seat draws on a pool of usage included in your organization's plan. You have run out, and the pool resets on a rolling window at the time shown.

**Likely cause 1: one session covered several tasks.** Each turn sends the model the whole conversation so far, the project context (`CLAUDE.md` plus any files Claude has read), and your new prompt. The conversation grows fastest of the three. A session that has wandered through three unrelated problems pays for all three on every new message.

*Fix:* run `/clear` when you switch tasks. It removes the chat history and leaves `CLAUDE.md` and your project files available, and it is the single most effective lever for both quality and cost. To decide, ask whether your next prompt would make perfect sense in a brand-new session. If it would, clear before sending it. After debugging a login redirect, for example, run `/clear` before asking for a database migration.

*Warning:* `/clear` cannot be undone. Copy out anything you may still need, or run `/compact`, which keeps a summary. The rule of thumb is `/clear` for a new task and `/compact` for continuing a long one.

**Likely cause 2: Opus handled routine work.** A turn on Opus costs several times more than a turn on Sonnet, and Sonnet costs more than Haiku. Using Opus for routine jobs drains a daily limit faster than anything else.

*Fix:* match the model to the job, and move lighter work off Opus.